Darnell, an engineering manager at an online bookstore, switched on Claude's pull request reviews for his entire GitHub organization. The checkout and search repositories get reviewed, while the mobile app repository doesn't. A cause to check is how the Claude GitHub App was installed. Code Review, once **Review runs** is set on an organization's row in **Organization settings > Claude Ship**, covers the repositories that the app can access. If the app was installed on selected repositories rather than all of them, Claude reviews those selected ones. To bring in the mobile app repository and any others left out, Darnell changes the app's repository access on GitHub. Covering an organization widely can raise Code Review spend significantly.